The `openshell-policy-advisor` skill file in the GitHub repository anthropics/claude-quickstarts sits under `managed-agents/self-hosted-sandboxes/openshell-policy/sandbox/openshell-skills/`, at `policy-advisor/SKILL.md`. It is one of two files that make up NVIDIA OpenShell's policy advisor guide. The copy is unmodified, comes from OpenShell v0.1.2, and is licensed under the Apache License 2.0, with copyright held by NVIDIA CORPORATION & AFFILIATES (2025-2026).